A participant's own answers can appear in published research in de-identified form, in line with what the participant chose during the interview where such choices apply. Separately, Anthropic may release and share summaries of the research, either aggregated or de-identified. Both kinds of publication belong to the terms of Anthropic Interviewer, the survey tool on Anthropic's consumer Claude products, for sessions finished on September 29, 2026 or later.